**Foundry supports browser use with Claude Opus 5.6 and the Fable models, right? I saw them listed for Foundry somewhere.**

You probably saw the list for Microsoft Foundry (hosted on Anthropic), which does include them. The Azure-hosted variant is narrower. For the browser use tool, the `browser_toolset_20260801` toolset that lets Claude operate webpages in your application's browser, Microsoft Foundry (hosted on Azure) lists no Claude Fable model and no Claude Mythos model, and Claude Opus 5.6 is missing too.

What remains on the Azure-hosted Messages API is Claude Opus 5.5, Claude Opus 5, Claude Opus 4.8, Claude Sonnet 5.6, Claude Sonnet 5.5, Claude Sonnet 5 and Claude Haiku 5.5. Confirm which hosting your Foundry setup uses before choosing a model.